**Q: I don't always know which reference genome or nf-core pipeline fits a public dataset. Is Claude supposed to help with that in the bio-research plugin, and where does it go after the data is ready?**

It is. Among its instructions for Claude, the GEO/SRA reference of the nextflow-development skill (in Anthropic's bio-research plugin) says to suggest an appropriate genome and pipeline, basing the suggestion on the organism and the data type. In the workflow's illustration, a human RNA-Seq study is summarized with the GRCh38 genome and the rnaseq pipeline. Once data preparation is complete, Claude is told to return to the skill's main SKILL.md workflow, where nf-core pipeline execution continues.